**Troubleshooting: a contract is processed in full on every Claude Messages API call**

*Symptom.* A Python service asks `claude-opus-5-6` many questions about one 50-page agreement, yet `cache_read_input_tokens` in `usage` never rises above 0.

*Cause.* The service passes `system` as a plain string and sets `cache_control` nowhere. On the Messages API, prompt caching is opt-in.

*Fix.* Turn `system` into a list of text blocks, instructions first and the document second, and mark the document block. Everything in the system message then becomes a cached prefix, while the question is left out of it.

```python
system = [
    {"type": "text", "text": "You are an AI assistant tasked with analyzing legal documents."},
    {
        "type": "text",
        "text": "Here is the full text of a complex legal agreement: [agreement text]",
        "cache_control": {"type": "ephemeral"},
    },
]
```

*Confirming the fix.* A zero on the very first call is normal. That call reports the whole system message, document included, as `cache_creation_input_tokens`, and only the user message as `input_tokens`. Send another question before the entry expires. Now `cache_creation_input_tokens` should be 0, `cache_read_input_tokens` should equal the full system message, and `input_tokens` should again cover the user message only.

*If the questions form a conversation.* The system breakpoint does not cover a growing message history. Keep it, and add a second one on the final content block of the final user message. That message's `content` has to be written as a list of text blocks so that a block can carry the marker:

```python
{
    "role": "user",
    "content": [
        {"type": "text", "text": "Good to know."},
        {
            "type": "text",
            "text": "Who can end the agreement early?",
            "cache_control": {"type": "ephemeral"},
        },
    ],
}
```